Not every leftover from an older model merely degrades output; some stop a request from running at all. A sample support-desk agent targeting Claude Opus 5 had such a setting at line 10 of `support_agent.py`. The audit in Claude Code (`/claude-api prompt-audit`) produced 10 findings, labeled this one an outage, ranked it at the top, and treated the rest as quality problems. The setting was `budget_tokens`, which Claude Opus 5 answers with a 400 error.